The product owner of a hotel-review summarizer wants the Claude bill reduced without worse summaries. The draft plan awaiting her approval says only "cheaper, same quality," which leaves every later result open to argument.

For a goal of lower cost subject to quality, three adoption gates are the search's objective, and they belong in the plan sign-off before round 1. A prompt edit, effort cut or model swap is adopted only when all three pass:

1. **Quality band:** the held-out score stays within a named band of the incumbent configuration.
2. **Cost margin:** the candidate is strictly cheaper beyond a registered margin, at the stated pricing basis.
3. **Mechanism:** the predicted cause shows up in the measurements. An edit meant to remove duplicate lookups must produce fewer tool calls.

A cost tie with the right mechanism is rejected, and so is a cost win with the wrong mechanism.